Model Builder, a managed-agent template in Anthropic's anthropics/financial-services repository, divides its work among three leaf workers (the subordinate workers created when the template is deployed): `data-puller`, `builder` and `auditor`. The arrangement is a task-decomposition split. Because the inputs come from trusted MCPs (Model Context Protocol connectors), the split serves artifact isolation and re-verification. Exactly one worker holds the `Write` tool.